`CMA_PG_USER=cma_server` is the line to add to `.env` when `docker compose up` stops with `required variable CMA_PG_USER is missing a value` on a new install of self-hosted Claude Managed Agents. After saving the file, start the development Compose stack again:

```bash
docker compose up --build -d
```

The line is for new installs only. Do not add it while upgrading an existing stack; upgrades have a separate fix for a missing `CMA_PG_USER`, and that is the procedure to follow.